**`match`: scoping checklist for Kubernetes federation rules**

`match` is the part of a Workload Identity Federation (WIF) rule that tests a Kubernetes token's claims before Anthropic exchanges it for Claude API access. It should be locked to the narrowest scope the use case permits. Four practices support that:

1. Pin both the namespace and the service-account name in `subject_prefix`.
2. Always set `audience`.
3. Create one rule for each namespace.
4. Scope an issuer that uses `inline` JWKS (signing keys pasted into the issuer's configuration) to a single cluster.

```json
"match": {
  "subject_prefix": "system:serviceaccount:inference:inference-worker",
  "audience": "https://api.anthropic.com"
}
```